**Checking the time and tokens a Bedrock session has consumed**

For the tokens a Managed Agents session (beta) on Amazon Bedrock has used so far, the example session response gives `input_tokens`, `output_tokens` and `cache_read_input_tokens`. It splits `cache_creation` into `ephemeral_1h_input_tokens` and `ephemeral_5m_input_tokens`, reports `list_cost` as an `amount` and a `currency`, and counts `web_fetch_requests` and `web_search_requests` under `server_tool_use`. All of these belong to the cumulative `usage` object. Timing figures such as `active_seconds` and `duration_seconds` are grouped in a neighboring object named `stats`.